**Q: Sendcloud plugin for Claude: anything for transit times? Brands?**

Both are covered. The Claude marketplace listing for the plugin from Sendcloud, a shipping platform, names two analytics tools for transit times, meaning how long shipments spend on their way. Going by the tool names, one gets transit times for carriers and the other for shipping options:

- `analytics_analytics_get_carrier_transit_times`
- `analytics_analytics_get_shipping_option_transit_times`

Two brand tools are listed as well. The first name indicates retrieval of all brands, and the second indicates retrieval of a single brand by its ID:

- `brands_brands_get_all_brands`
- `brands_brands_get_brand_by_id`

The repeated prefixes, `analytics_analytics_` and `brands_brands_`, are part of the names exactly as listed.